**How to find sensitivity labels for files uploaded to a Claude project**

Files in claude.ai projects need a different approach from files in chats when you look for Microsoft Purview sensitivity labels (MIP labels). The Compliance API reports these labels in beta for Claude Enterprise organizations, in a field called `purview_sensitivity_labels`.

1. **Skip file metadata and chat messages.** Get file metadata and the `files` entries of Get chat messages can show labels for chat files. For project files, the field is always absent or `null` in both.

2. **Read the Activity Feed.** Three activities can carry labels: `claude_project_file_uploaded`, `claude_project_document_uploaded`, and `claude_file_uploaded`. A file that lacks the field elsewhere may show its label here.

3. **Expect gaps for text-only content.** Word and PowerPoint files in a project on claude.ai have no labels in any of these places, because they reach Claude only as text. Connector text is in the same position, and so are Word and PowerPoint files in a chat that has code execution off.

4. **Translate IDs into names.** Each label entry has a `label_id` GUID. List your labels in Microsoft Purview and look up each GUID to get the display name. The Activity Feed doesn't return `label_name`, the name stored in the file, and where other endpoints do return it, the value can differ from the Purview display name.

5. **Record a missing field as unknown.** Absence or `null` says that Anthropic recorded no answer. The organization may not get labels, the upload may predate labels being on, or the way the file was added may be the reason. The file can still be labeled.